**Decision Guide: Matching a Task to the Sigma Connector for Claude**

The Sigma connector in the Claude marketplace covers several kinds of data work. The cases below match a need to what the connector's listing offers.

**You don't yet know where the relevant data is.** The connector lets you search across your organization for it.

**Your question is complex and will take several passes.** Iterating on complex questions is one of the stated uses, so you can keep refining what you ask.

**You would rather not write SQL.** According to the marketplace listing, detailed analysis can be done in natural language, and insights can be uncovered without writing SQL.

**The job calls for an agentic workflow.** You can kick one off by calling a Sigma agent through the connector.

**Other people need to see the result.** Have Claude build a Sigma workbook. That saves your analysis in a dashboard, which you can share with others.

**You want to know exactly which tools come with it.** There are ten: `begin_session`, `describe`, `list_documents`, `query`, `search`, `screenshot`, `list_resources`, `read_resource`, `call_agent` and `build_workbook`.

These cases can follow one another in a single piece of work. A user might search the organization for data on a topic, refine a question about it in plain language over a few rounds, and finish by asking Claude for a workbook so that colleagues can view the dashboard.